**Renaming a memory store from the command line**

To change a memory store (a workspace-scoped container for agent memories) from a shell, set `MEMORY_STORE_ID` and `ANTHROPIC_API_KEY`, then put the new values in the JSON passed to `-d`. This command sets a new name:

```bash
curl https://api.anthropic.com/v1/memory_stores/$MEMORY_STORE_ID \
    -H 'Content-Type: application/json' \
    -H 'anthropic-version: 2026-10-21' \
    -H 'anthropic-beta: agent-memory-2026-07-22' \
    -H "Authorization: Bearer $ANTHROPIC_API_KEY" \
    -d '{"name": "project-notes"}'
```

The POST request it makes goes to the Claude API's beta Update a Memory Store endpoint.